A meeting-notes product connects its agent to a calendar MCP server over OAuth. The developer has sketched a background job that renews expiring tokens and rewrites the agent's configuration each time.

Claude Managed Agents makes that job unnecessary, because tokens don't live on the agent. Each entry in the agent's `mcp_servers` array declares `{type, name, url}` and carries no auth. Credentials are kept in vaults, and a session gains access by attaching them:

1. Declare the calendar server in `mcp_servers` when creating the agent.
2. Store the OAuth credential with the SDK call `client.beta.vaults.credentials.create`.
3. Pass the vault in `vault_ids` when creating the session.

Anthropic refreshes OAuth tokens automatically, using the refresh token stored with the credential, so the renewal job can be dropped.